Sometimes a developer using the Claude Messages API wants to decide precisely which content ends up in the prompt cache. Automatic caching, enabled by a top-level `cache_control` field, leaves the placement to the system. For finer control, the developer attaches `cache_control` to particular content blocks. Markers set this way are called explicit cache breakpoints.